**Keeping the shared band tree valid on older Claude Code releases**

When mods shared one drawing above the prompt, which was the case before Claude Code v2.1.323, an author who preserved later mods' drawings also had to keep the tree valid. That meant leaving off these props:

```text
width, height, minWidth, minHeight, position, top, left, right, bottom, display, overflow
```

The restriction covered the container holding the later drawings and every container of the same kind enclosing it: the `Box` whose children included the result of `await next(e)`, and any `Box` around that one.